**Where the text "Claude LTI" is typed in Canvas**

A Canvas administrator integrating Claude for Education types "Claude LTI" twice while creating an LTI key: once as the Key Name and once as the Title. A third field, Description, is filled with a few words of the administrator's own about the LTI 1.3 app. These entries label the Claude LTI Developer Key, the key made through "+ Developer Key" and "+ LTI Key."